**A colleague says that an edited history breaks a Message Batches item every time, with the "bound to a different conversation" error. Should I plan retries around that?**

Your colleague's rule is too broad. The outcome depends on the item's `prefix_mismatch_behavior`, set in `params.thinking.block_binding`. That setting governs thinking blocks that fail the prefix check, which happens when something before a block changed after Claude produced it.

- **Set to `"error"`:** the item resolves as `errored` when a block fails the check.
- **Left unset:** the item never gets that 400 error. The API drops the invalid blocks, or on some models can let them through.

Plain retries wouldn't help with the `errored` case, because an identical request still contains the change that failed the check. Find what your code altered and make it append-only.